**Our edge proxy allowlists paths and drops `Authorization` headers on anything it doesn't know. What does risk detection need from it? Self-hosted Claude Managed Agents.**

It needs one path and one header. The proxy must pass requests for `/cma-server/console/features`, and it must keep the caller's `Authorization` header on them. Allowing the path while stripping the header isn't enough.

The rule covers every proxy in front of the server, so check each one if traffic goes through a chain. A proxy that gets this wrong can make risk detection go missing from the console. If the feature is still absent after the fix, look at the other known causes, such as the server's release, the `risk_detection.serve` setting, and the database migration.